Anthropic's Graphite case study describes code review as a critical bottleneck in modern software development. It says big tech companies like Google and Facebook have sophisticated internal tools for the process, while most engineering teams struggle with basic GitHub workflows and developers wait hours or days for feedback. Graphite co-founder Tomas Reimers is quoted as saying: "The open secret in dev tools is that almost every company builds tooling on top of GitHub to improve it for teams."